Because one user in the Zoom Video SDK can have several share streams active at once, the Zoom plugin's Windows example `ScreenShareManager` identifies a share by its `IZoomVideoSDKShareAction*` pointer. Lookup loops over a `std::vector` comparing that pointer, and removal pairs `std::remove_if` with `erase`. Each element, holding the action, the `IZoomVideoSDKUser*`, the `ZoomVideoSDKShareType` and an `isSubscribed` flag, is a `ShareSubscription` struct.

```cpp
void RemoveSubscription(IZoomVideoSDKShareAction* action) {
    activeSubscriptions_.erase(
        std::remove_if(activeSubscriptions_.begin(),
                       activeSubscriptions_.end(),
                       [action](const ShareSubscription& s) {
                           return s.action == action;
                       }),
        activeSubscriptions_.end()
    );
}
```